**Is Claude Opus 5 only reachable through Anthropic's own API? My company buys everything through cloud vendors.**

No, the Claude API is one of seven platforms that offer Claude Opus 5. The full set is:

1. Claude API
2. Amazon Bedrock
3. Amazon Bedrock (bedrock-runtime)
4. Claude Platform on AWS
5. Claude Models on Google Cloud (Google managed)
6. Claude Models on Google Cloud (Anthropic managed)
7. Microsoft Foundry

That gives you three AWS options, two Google Cloud options and one Microsoft option. Before committing, note that Claude Opus 5 is a legacy model: it remains available, but you should consider Claude Opus 5.6, the current Opus model.